A scenario list is a part of the prompts in a role-based Claude application. Each item names a common scenario and gives the response expected of the character in that case. Its purpose is to let Claude deal with diverse situations without breaking character. One item from Anthropic's AcmeBot enterprise chatbot example shows the shape:

```text
- If unclear on a doc: "To ensure accuracy, please clarify section 3.2..."
```